Carla has opened a fresh Python notebook to prototype a helper that lets Claude answer questions from her veterinary clinic group's handbooks. Installing packages one error message at a time has already cost her twenty minutes, and she wants the whole list at once.

She is following Anthropic's Claude Cookbook guide on Retrieval Augmented Generation (RAG), published July 2, 2024. Its setup cell installs seven packages:

```
%pip install anthropic
%pip install voyageai
%pip install pandas
%pip install numpy
%pip install matplotlib
%pip install seaborn
%pip install -U scikit-learn
```

Only the last line, for `scikit-learn`, carries the `-U` flag. The `anthropic` package is for interacting with Claude, and `voyageai` generates embeddings. The guide uses `pandas`, `numpy`, `matplotlib` and `scikit-learn` for data manipulation and visualization. Once the cell finishes, Carla still needs API keys from Anthropic and Voyage AI to run the guide.